Sign-ups for a dog-grooming booking platform have reached 870 salons, and sales expects several hundred more this year. Each salon's uploaded Claude instructions live in a compartment of their own, and the engineer wants to know how long that pattern can keep growing.

On Claude Platform the compartment is a workspace, and the instructions are custom Agent Skills: folders of instructions, scripts and resources uploaded through the Skills API. A workspace per tenant is the right design, because the workspace is the isolation boundary for custom Skills. By default, an organization can have up to 1,000 workspaces.

An organization that needs more than 1,000 for tenant isolation has to contact its account team. Doubling salons up in a shared workspace would undo the separation, since any API key with access to a workspace can read, use and delete all of its custom Skills.